**`defaultHeaders` for `X-Api-Key` in the TypeScript SDK v1**

`defaultHeaders`, an option of the `Anthropic` client constructor, lets you set `X-Api-Key` yourself in v1 of `@anthropic-ai/sdk`. That version uses Claude API version `2026-10-21` and sends the API key as `Authorization: Bearer <key>`, so the option is useful when a proxy or gateway reads `X-Api-Key`. Adding `Authorization: null` stops the key from going out in that header as well.

```typescript
const client = new Anthropic({
  apiKey,
  defaultHeaders: { "X-Api-Key": apiKey, Authorization: null }
});
```